`file_upload`, in the browser toolset of Anthropic's beta Messages API, sets the value of a file-input element to one or more files. The `target` must be an element reference (`BetaBrowserRefTarget`), meaning a reference returned by a prior `read_page` or `find` result. At least one of `paths` or `document_ids` is required to say which files to use, and `tab_id` is optional.

```json
{
  "name": "file_upload",
  "toolset_name": "browser",
  "input": {
    "target": {"type": "ref", "ref": "ref_7"},
    "paths": ["report.pdf"]
  }
}
```